**Q: We want to give a few senior engineers looser Claude Code rules than everyone else. Does it matter what kind of group we use?**

Yes. Pick a group that your identity provider syncs, so that no one can add themselves to it in the admin console and pick up the relaxed policy.

Claude Code group configurations, which give a group its own server-managed settings, accept two kinds of group: those synced from your identity provider through SCIM and custom groups managed in the admin console. For a configuration that loosens policy, choose the synced kind after you click **Add configuration**. The feature is for Enterprise plans and isn't available yet to organizations with HIPAA enabled.